An application that sends identical tool definitions to the Claude API in a different sequence on each request does not break earlier reasoning by doing so. This holds on Claude Mythos 5.2, Sonnet 5.5+ and the other models with preserved thinking, where replayed thinking blocks must match the conversation that produced them. Tools are matched up by name, not by their index in `tools`: the conversation check treats them as a name-keyed set. A tool list that grows when a plugin connects is a different case and can count as a change.